**Browser use: screenshots and the messages cache**

Browser use on the Claude API carries the same screenshot-related caching consideration as computer use. The presence or absence of screenshots in the conversation affects the messages cache, which is the part of the prompt cache covering `messages`, after `tools` and `system`. The underlying rule is that switching a request between having images and having none invalidates the messages cache, and browser screenshots fall under it.